Two agents power a community radio station's scheduling tool. One is a custom loop on the Messages API; the other runs on Claude Managed Agents. The station's volunteer developer wants to keep spending in check on both and hopes a single setting will cover them. It will not, because each API has its own mechanism. The Messages API offers task budgets, a beta feature on select models such as Claude Opus 5.5 that gives Claude an advisory token allowance through `output_config.task_budget` and the `task-budgets-2026-03-13` header. Claude Managed Agents has no task budgets; session budgets are the way to cap spend there. A Managed Agents budget amount is written in cents, so "500" means $5. The developer adds a task budget to the custom loop and a session budget to the managed agent.